Someone has to own the conformance test for a Model Context Protocol (MCP) Standards Track SEP that changes observable protocol behavior. The natural owner is the person who already guides the proposal through review, follows progress on its reference implementation and handles its status changes, because adding one more responsibility there costs little. That person is the SEP's sponsor, and SEP-2484, created on 2026-03-27, assigns the obligation accordingly. The sponsor must see that a scenario is written, even when the SEP author does the actual writing.